**Recognizing an `fdis_` identifier**

An ID that starts with `fdis_`, such as `fdis_01SDCCSbTxrXDpWc1phhtcfK`, appears in the Claude API as the `id` of a federation issuer. The sample record holding that ID is named `github-actions`, gives `https://token.actions.githubusercontent.com` as its `issuer_url`, and has `"federation_issuer"` as its `type`. This record is the item in the `data` array of the example response for List Federation Issuers, the endpoint at `GET /v1/organizations/federation_issuers`.